**Q: For my Claude API caching test I send two similar prompts, each with a fresh timestamp in the system prompt so I can tell them apart. That's close enough, right?**

No. A cache probe (a scratch script that tests prompt caching) sends one request two times, and the two must match byte for byte. Dynamic content above a cache breakpoint, the marker that ends the cached prefix, is a known cache-breaker, so your changing timestamp can cause a miss by itself and muddy the result. Build the request once and send that exact payload twice. Also make it representative of what your application really sends, then check `cache_read_input_tokens` on the second response.